**A second reader that can't touch the work**

Yusuf maintains firmware and lets Claude Code run long migrations. He would like something to look over the conversation for points he overlooked, but he worries that a second agent might edit files or steer the work midway.

The "You should know" mod in Claude Code gives him the review without that risk. It is a built-in plugin, off by default, that requires v2.1.287 or later. While it is on, a side agent rereads the conversation from time to time as Claude works through a longer task, and a finding appears as a short note above the prompt input.

The side agent is a separate request to the same model the session uses, and it has no tools. It can't read files, run commands, or change what Claude does. Yusuf enables it with `/plugin enable cc-plugin-you-should-know@builtin`.